**Cleaning up headers in our HTTP layer. When exactly does a request that we pay for need `user-profiles-billing-2026-10-01`?**

Check whether the body contains `billing_policy`, the Linked billing field that chooses who pays for a Claude API request. There are two ways to pay for a linked customer's request yourself, and they differ here:

- With `billing_policy` left out, the beta header is optional.
- With `billing_policy` set to `{"type": "billing_policy", "bill_to": "self"}`, the beta header is required.

A simple rule for your HTTP layer is to attach `user-profiles-billing-2026-10-01` to every request that carries `billing_policy`. Both forms still send the customer's user profile ID in `anthropic-user-profile-id`, and both are refused with `linked_billing_required` if Anthropic has limited your organization to billing customers. Linked billing is a beta feature of Claude Platform OAuth.